A security engineer, Hiro, is adjusting which codebases Claude may write to and which it may only read from Slack. Two of his updates fail with different codes, and he wants one routine that reports the offending entries for both.

One routine is enough. In the beta Claude Tag organization API, `BetaRepositoryReadOnlyErrorDetails` (code `repository_read_only`) and `BetaRepositoryWritableErrorDetails` (code `repository_writable`) both carry this field:

```
repositories: array of string
```

It lists each such entry as sent, in the order sent. Both errors use HTTP 400 and concern access granted by a Bundle, the object being updated. `repository_read_only` occurs when an added entry of `repositories` would raise read-only access that the Bundle grants and the request leaves `read_only_repositories` out. `repository_writable` occurs when an added entry of `read_only_repositories` names a repository the Bundle grants write access to and the request leaves `repositories` out.